**`gitlab`, `cli` and sha names in Anthropic Java SDK 3.22.0**

`gitlab`, a plugin marketplace source, and `cli`, a component type, had their SDK names changed in Anthropic Java SDK 3.22.0 (2026-12-14) to follow each language's spelling of GitLab and CLI. Names with the word sha changed likewise to follow each language's spelling of SHA. These are `commit_sha` and `last_sync_read_sha` on plugin marketplaces, and `sha` on the beta Managed Agents commit checkout.